**Plugin sources fetched without credentials**

Credential-free fetching applies to every plugin source in a synced Claude organization marketplace (Team and Enterprise plans) that falls outside the cases where private access is allowed. Such a plugin source must be a public repository on github.com, gitlab.com, or bitbucket.org, and any other host is rejected. When the code is in a private repository that doesn't qualify, copy the plugin folders into the marketplace repository, using a git subtree or a CI step that vendors the files, and switch each plugin's `source` in `marketplace.json` to a relative path:

```json
"source": "./plugins/my-plugin"
```